Credentials can sit in a shell's environment in several spots: `ANTHROPIC_API_KEY`, `ANTHROPIC_AUTH_TOKEN`, or an `Authorization` or `X-Api-Key` line inside `ANTHROPIC_CUSTOM_HEADERS`. The latest Claude Platform `ant` CLI has one switch that sets all of these aside for an API request, as long as no key or token is piped in. The two variables are ignored and the header lines are removed whenever the command includes `--profile`, as in `ant --profile other-ws models list`.